`PdfWriter` is the pypdf object that collects pages for a merged document in the research-agent `pdf` skill of anthropics/claude-agent-sdk-demos. A single writer is created first. Each input is then opened with `PdfReader`, every page goes in through `writer.add_page(page)`, and `writer.write(output)` saves the result to a file opened in `"wb"` mode.

```python
from pypdf import PdfWriter, PdfReader

writer = PdfWriter()
for pdf_file in ["doc1.pdf", "doc2.pdf", "doc3.pdf"]:
    reader = PdfReader(pdf_file)
    for page in reader.pages:
        writer.add_page(page)

with open("merged.pdf", "wb") as output:
    writer.write(output)
```